**Leave past turns exactly as they were**

With Claude Fable 5.1, an agent harness should send earlier turns back untouched and only append new ones. Modifying or removing something already in the history counts as an edit to earlier turns, and the thinking blocks that follow the edit are invalidated. If your harness makes such edits between requests, switch it to append-only handling. The same fix applies when requests fail with the text `bound to a different conversation`.